A cautious platform engineer never runs a script against her company's workspace without knowing what it will leave behind. In the "Agents that remember" workshop from Code with Claude 2026, `scripts/bootstrap.sh` does four things. It downloads the preview `ant` command-line tool to `./ant`. It creates an agent and an environment, or reuses existing ones. It creates three seeded historical sessions in the workspace. Finally, it writes the resulting IDs to a file named `.bootstrap-vars`. Her organization must be opted into the research preview before she runs it. Afterward she loads the file:

```bash
source .bootstrap-vars        # sets PATH, AGENT, ENV, HIST1/2/3
```

Later workshop commands refer to `$AGENT` and `$ENV`, which is why the file needs to be sourced in the terminal she works in.